An in-place re-grade follows any grader fix made partway through `/claude-api hillclimb`, the loop for improving a Claude-powered app against a fixed eval. It covers every variant (each version of the app tried so far) and uses the outputs already stored for each. The old grades are overwritten only after a comparison with the new ones that answers two questions: how many cases changed grade, and is the ranking of variants still the same? The answers determine whether the loop continues or a restart from baseline is proposed.